The **Claude's connectors** tab, under **Organization settings > Claude Tag**, is where an admin adds the Salesforce connector. Click **Add**, select **Salesforce**, and complete the connect form with the client ID, client secret, token URL and allowed host. Clicking **Connect** saves it. The first credential added for a service from this tab is on in every workspace and channel immediately after saving, so decide on its reach beforehand.